An analyst is writing a Python script for an investor newsletter. She wants to hand a quarterly report to Claude Platform once, keep a handle to it for later questions, and log how large the stored copy is.

The Claude Files API does this in one call, `client.files.upload`, available with no beta header in Anthropic Python SDK 0.124.0 or later. The tuple gives the filename, the content opened in binary mode and the content type. Passing a `Path` is the shorter alternative.

```python
import anthropic
from pathlib import Path

client = anthropic.Anthropic()

uploaded = client.files.upload(
    file=("report.pdf", open("report.pdf", "rb"), "application/pdf"),
)
# or: client.files.upload(file=Path("report.pdf"))
print(f"File ID: {uploaded.id}")
print(f"Size: {uploaded.size_bytes} bytes")
```

The returned object has both values that she needs. `uploaded.id` is the file ID, used as `file_id` in Messages API content blocks, and `uploaded.size_bytes` is the size in bytes.